**Q: I'm new to prompting. I gave Claude one huge prompt with a lot of steps, and the results are inconsistent. A colleague said to "chain" it. What does that mean, and why would it help?**

Chaining prompts means breaking a complex task into smaller, more manageable subtasks that Claude works on individually. The reasoning is about attention: each subtask gets Claude's full attention, instead of Claude handling everything at once. That improves accuracy and reduces errors and inconsistencies, which is the symptom you describe. Try splitting your steps into separate prompts.

This explanation was given in reference answers in the evaluation of the Claude Cookbook's retrieval augmented generation guide, published July 2, 2024. It was general prompting advice for Claude at that time and was not tied to one model version.